A colleague tells a technical writer at a design tools company that there is now a screen showing how their published Claude integration is performing. He is updating the team handbook and needs to record where it is and whether it has been released yet.

The screen is the observability dashboard for Claude connectors, which shows how a connector published in Claude's directory performs across Claude product surfaces. It became available on June 8, 2026, and Anthropic released it in public beta, a status his handbook entry should note. It is found in Claude itself: open Organization settings and look under Directory. Reaching it requires Admin or Owner access on a Team or Enterprise plan, so he adds that condition beside the location. On Enterprise, an Owner can also delegate access through a custom role.